**PDF, text, custom content: differences?**

*Three document options for Claude citations. What separates them?*

Mainly the way each is chunked, meaning divided into the smallest units that a citation can point to. The Claude API's citations feature accepts these formats:

- **PDF:** the API extracts the text and splits it into sentences automatically.
- **Plain text:** the API also splits it into sentences by default.
- **Custom content:** you supply a list of content blocks, and the API uses them exactly as given, without any additional splitting.

The format also determines how locations come back: page ranges for PDFs, character ranges for plain text and block ranges for custom content. Whichever you choose, only text can be cited, and every document in the request needs citations enabled.